**Q: Why not just train models to push back more? Wouldn't that fix sycophancy?**

Pushing back on everything creates a different problem. Sycophancy, an AI model's habit of saying what pleases the user rather than what is accurate, is hard to solve because the goal is balance. Nobody wants an assistant that is constantly disagreeable or combative and debates every task. A model also should not always fall back on agreement or praise when the user needs honest feedback. Anthropic, which develops Claude, notes that humans struggle with the same choice between keeping the peace and speaking up, and an AI makes that judgment hundreds of times across very different topics without understanding context the way people do.